Knowing that output A beat output B in a blind comparison does not tell a skill author why it happened or what to change. The skill-creator plugin assigns those questions to a dedicated agent, which studies the comparison results, works out the reasons behind the win and generates improvement suggestions. That agent is the Post-hoc Analyzer, and its instructions are in `plugins/skill-creator/skills/skill-creator/agents/analyzer.md` in the GitHub repository anthropics/claude-plugins-official.